Some Claude Cowork users have an admin who manages plugins and has not yet made a particular one available. They can still get a compliance brief drafted, one covering what changed in a regulation, which provisions apply, and what to do by when. An ordinary prompt asking for that brief is enough, so there is no need to wait for the Regulatory Legal plugin.